**Seeing child thread status from the primary stream**

A client that watches only the primary stream of a Managed Agents session (beta, Claude API) still learns when a child thread starts running, goes idle, terminates or retries after a transient error. Status changes are written to the thread's own stream, and those of child threads are cross-posted to the primary one as well. This double delivery applies to all four `session.thread_status_*` event types, whose suffixes are `running`, `idle`, `terminated` and `rescheduled`.